For working with Scribe documents from Claude, the tool names to know are `search_documents`, `list_all_documents`, `read_document`, `show_document` and `update_document_sharing`. By their names, they cover searching, listing, reading, showing and updating the sharing of documents. All five belong to Scribe MCP, which is listed in the Claude marketplace.